**How do I tell from the API response that Claude wants a shell command run, and where is the command?**

Check `stop_reason`. When Claude calls the Claude API bash tool, the response has `stop_reason: "tool_use"`, and its `content` includes a `tool_use` block with an `id`, the name `bash`, and an `input` object. In a sample response from `claude-opus-5-6` to a request to list Python files, the block looks like this:

```json
{
  "type": "tool_use",
  "id": "toolu_01A09q90qw90lq917835lq9",
  "name": "bash",
  "input": {
    "command": "ls *.py"
  }
}
```

Read `input.command`, run it in your application's bash session, and send the output back as a `tool_result`. A `text` block can come before the `tool_use` block, so look for the block by its `type`.